**When to look and what to read for customer EFS status**

Two questions come up for any platform on Claude Platform that provides Enterprise Frontier Safeguards (EFS) to customers: when is it worth checking a customer again, and where is the current answer? A webhook notification helps with the first, since Anthropic sends it when a customer's status might have changed. The customer's user profile answers the second, because the real status is stored there. The notification is the `user_profile.program_status_updated` event, and the stored value is the `programs.efs` field, written `Programs.Efs` in the C# and Go SDKs.